**I'm new to using Claude in Slack, and it just disconnected an hour into a coding task. Have I lost everything?**

Not everything. A Claude Tag disconnect means that the sandbox, the machine running your thread's session, stopped partway through a turn. The thread's conversation stays intact. So does anything Claude had already moved off that machine: work pushed to a branch, opened as a pull request, or posted into the thread.

What's at risk is material that existed only on the machine that stopped. Those files and drafts may not carry over if Claude moves to a fresh machine. Once Claude is working again, check the files and drafts from before the disconnect and ask it to redo whatever is missing.